A product manager has been adding market research and competitor analysis to a shared workspace in Claude for weeks. Two worries nag at him. Will a new chat there see files he uploaded earlier, and what happens as the pile nears the limit?

The workspace is a Claude Project, and Anthropic's March 5, 2026 guide "Skills explained" answers both questions. Everything uploaded to a project's knowledge base becomes available across all chats within that project, and Claude uses the material automatically to give more informed, relevant responses. He doesn't need to upload a file again for each chat. On size, each project includes a 200K context window. When project knowledge approaches context limits, Claude enables Retrieval Augmented Generation (RAG) mode, which expands capacity by up to 10x.